configure is the setup skill of the Greenhouse plugin for Claude. It checks the connection, matches the person's Greenhouse user and lists their open reqs (job requisitions). The skill then shows which of the plugin's skills the person's MCP (Model Context Protocol) access unlocks, and which scopes a Site Admin must add.